`@completion` is the argument that gives shell completion for Anthropic's `ant` CLI, the terminal client for the Claude API. It is followed by one shell name: `zsh`, `bash`, `fish` or `pwsh`. The single quotes around it must stay, since PowerShell treats an unquoted `@completion` as a variable and drops it.

```sh
ant '@completion' zsh
ant '@completion' pwsh
```